When a broken-down machine shows a fault code, the manufacturer's manual offers a route to follow, because it contains troubleshooting trees organized by those codes. Claude is told to find the displayed code in the manufacturer's own tree and to "cite the page" of the manual. That instruction belongs to breakdown-diagnosis, a skill in the Claude for Manufacturing plugin from Anthropic, and appears in the skill's evidence-sources reference.